Unenforceable in California under Bus. & Prof. Code §16600, restricted in many EU jurisdictions, enforceable with limitations elsewhere: this three-way summary describes non-solicits and non-competes, and it is marked `[jurisdiction — verify]`. Claude is meant to check a vendor contract's actual governing law against it before taking the team's playbook position at face value. The summary is one item in the jurisdiction delta check of vendor-agreement-review, a skill in the commercial-legal plugin of Anthropic's claude-for-legal repository.